Priya, a design consultant, is creating new brand guidelines for a client. She has the client's existing brochure as a PDF, survey results in a CSV, some notes in text files, and further material in Google Drive. She wants Claude to draw on all of it whenever she works on this job.

The place for it is the knowledge base of a Claude project, the store of content that belongs to that project. Priya can add to it by uploading PDFs, documents, CSVs or text files, or by connecting to Google Drive. Claude processes this information and uses it as context, and anything added there is used across all chats within that project. When she later starts a chat in the project about colour usage or tone, Claude can reference the client's existing branded materials in its response without her attaching them again.